**Since updating Claude Code, every prompt fails with "You are not signed in to your organization's gateway". We go through a Bedrock proxy with OIDC. What did we miss?**

Check the terminal's redirect URI. With identity provider sign-in to an Amazon Bedrock proxy, and a sign-in flow that isn't `broker`, the URI ending in `/gateway-sign-in/callback` must be registered at your identity provider before developers use Claude Code 2.1.336 or later. Until it is, developers who are signed in to your organization can't sign in to the proxy, and Claude Code refuses each prompt with a message beginning `You are not signed in to your organization's gateway`. Once an admin registers the URI, each developer runs `/login` in Claude Code.